# Design note: git access for a self-hosted runner image

**Scope.** This note covers how git reaches repositories from runners in a Claude Code self-hosted environment, which is in public beta on Team and Enterprise plans. Runners are the processes that execute cloud sessions inside our network.

**Who performs the clone.** Repositories selected at session creation are cloned by the runner or by our `checkout` lifecycle hook. Anything added later is cloned by Claude with `git clone` over HTTPS. Our runners don't use `--use-anthropic-git-proxy`, so a late clone fails with a git authentication error whenever nothing on the host can read the repository.

*Decision:* user guidance will say to pick all needed repositories when creating a session.

**Certificate trust.** Our egress passes through a TLS-inspecting proxy. Without its root certificate authority (CA), a runner quits at startup with `RegisterRunner failed:` and an error like `self signed certificate in certificate chain`. Pointing `NODE_EXTRA_CA_CERTS` at a PEM file holding that root CA solves this for the runner and, by inheritance, for its sessions. Git doesn't read that variable.

*Decision:* set `NODE_EXTRA_CA_CERTS` once in the runner's environment, and set `GIT_SSL_CAINFO` too, since our clones go through the same proxy.

**First response to failures.** A session that fails immediately after a runner picks it up shows its error when opened in claude.ai/code.

*Decision:* on-call staff read that error before changing anything, and they check the runner's git credentials when it reports that git couldn't authenticate.